**Why "discuss only tax topics" is not a limit**

"Discuss only tax topics" reads the system prompt, the developer's standing instructions to Claude, in a chat tool sold to accounting firms. Its developer assumes this line makes the tool non-promptable on Claude Platform, meaning that the instructions, the output, or both are reliably limited.

A system prompt alone does not do that. Accountants still type their own requests, so instructions are open-ended, and an assistant covering one field stays promptable when people ask in their own words and get Claude's answers as written. The product needs guardrails that enforce the limit.

This affects who can be served: with Enterprise Frontier Safeguards (EFS), each customer of a promptable offering must be eligible when first served with EFS.

If unsure, the developer should contact the Anthropic account team before going live, describe the inputs, the visible output and the enforcement, and treat the tool as promptable until an answer arrives.